**Pods still listed after stopping my compromised MCP tunnel. Is that OK?**

*After the Owner archived our Claude Enterprise tunnel, I ran the Helm stop commands, but `kubectl -n mcp-tunnel get pods` isn't empty.*

Only two kinds of pod can stay:

- `mcp-tunnel-setup` pods from a failed setup Job, until you delete the stored credentials
- With Argo CD, finished pods of the `mcp-tunnel-cert-renew` CronJob

For any other tunnel pod, run the stop commands again:

```bash
kubectl delete deployment,replicaset -n mcp-tunnel -l app.kubernetes.io/instance=mcp-tunnel --cascade=orphan
kubectl delete pod -n mcp-tunnel --grace-period=1 \
  -l app.kubernetes.io/instance=mcp-tunnel,app.kubernetes.io/component=gateway
helm uninstall mcp-tunnel -n mcp-tunnel
kubectl -n mcp-tunnel get pods
```

With Argo CD, automated sync must be off first. Both Argo CD and `kubectl apply` installs leave out `helm uninstall`.